**Q: No Learning Commons connector. Can `k12-lesson-plan-creation` still do a history lesson?**

It can, with a disclaimer. The Learning Commons Knowledge Graph is a Claude connector that gives access to academic standards across all 50 states. When it is connected, Anthropic's `k12-lesson-plan-creation` skill grounds a social studies lesson using the Social Studies part of `references/learning-commons-kg.md`. When it is not connected, Claude is told to proceed from best knowledge and add a disclaimer footer to the lesson. Both paths follow "Step 2 — Ground in standards" in the skill's SKILL.md. Without a state standard, Claude is still told never to fall back to the C3 Framework, an inquiry design framework, in its place.